Marta runs a small landscaping firm and has known most of her clients for years. She worries that if an assistant writes her overdue-payment emails, they will read like a form letter from a stranger, even though her name is at the bottom.

The invoice-chase skill in Anthropic's Small Business plugin (GitHub repository anthropics/knowledge-work-plugins) addresses this with an instruction that applies before any writing starts. It tells Claude to read the plugin's shared voice profile before drafting payment reminders. The voice profile is what decides how a message sounds. The skill gives its reason in one sentence: "Reminders go out under the owner's name." Since Marta's clients will see her as the sender, Claude is directed to consult the profile first and only then write the drafts.